**I'm new to Claude Academy and the lesson videos move a bit slowly for me. Can I speed them up, or skip watching and just read what's said?**

Speed is adjustable, and reading is possible for some lessons. To change how fast a Claude Academy lesson video plays, open the gear menu in the video player and choose a playback speed there.

For reading, look directly under the player, which is where a transcript appears. Only some lesson videos have one, so don't count on finding a transcript for every video in a course.